**Exact wording of the history-editing 400**

The history-editing 400 is the Claude API's rejection of a resent thinking block whose system prompt, tool list or earlier messages have changed, on models such as Claude Fable 5.2 and Claude Opus 5.6. Its core text is:

```
messages.N.content.M: Invalid `signature` in `thinking` block. The block is bound to a different conversation. Remove the block, or set `thinking.block_binding.prefix_mismatch_behavior` to "drop_block".
```

Two additions are possible. If the request didn't carry the beta header (`thinking-binding-controls-2026-08-01`), a sentence names it. Optionally, another sentence identifies the first message that changed.